Setting up a JWT library for a podcast hosting service, a developer reaches two required settings, the algorithm and the token type. She needs to know what the tokens sent for her customers' AI agents declare.

Those tokens are workload authorization grants: short-lived JWTs that Anthropic sends to an OAuth token endpoint for agents in Claude Managed Agents (beta, available by request). Decoded, the header looks like this:

```json
{
  "alg": "ES256",
  "typ": "oauth-wag+jwt",
  "kid": "key-..."
}
```

`kid` picks the issuer's key that verifies the signature. `alg` must equal that key's own `alg`, currently `ES256`, and her server should never accept `none` or an HMAC algorithm. `typ` must be `oauth-wag+jwt`. Claude Tag's tokens have a different format and don't pass these checks.